**`helm uninstall` finished, but old setup pods from a botched first attempt are still in the namespace of our Claude Enterprise MCP tunnel install. One command for that?**

Yes. When a failed setup Job or its pods remain after you remove a Helm install, delete the Job together with its objects:

```bash
kubectl delete job,sa,role,rolebinding,netpol -n mcp-tunnel \
  --field-selector metadata.name=mcp-tunnel-setup
```

The field selector restricts the deletion to objects of those five types named `mcp-tunnel-setup`. Run it in the departing install's own cluster context, and if the install has another name, use that name in place of `mcp-tunnel`. You can see whether such pods remain with `kubectl -n mcp-tunnel get pods,secrets`, which should show nothing from the install apart from any renewal pods that stay on Argo CD.